To hand a tool's result back to Claude from OpenAI SDK code, Anthropic's OpenAI SDK compatibility layer offers two roles. With the first, the result may be a string or `text` parts, `tool_call_id` has full support, and `name` is disregarded; that role is `tool`. With the second, the supported content is a string and `name` must be included even though its value goes unused; that role is `function`.